Enterprise Admin API keys used to sign Claude Enterprise members out everywhere (a beta capability of the Admin API) should exist before an incident happens. The organization's primary owner creates the key and selects the `write:members` scope. If the same key will also look members up by email address, it needs `read:members` too. A key with `write:members` works only in the organization where it was created, which means each linked organization requires a key of its own.